On a whiteboard at a ferry operator's office are four boxes: "fetch jobs", "reply to the caller", "run the job" and "check the message is genuine". The developer of the timetable-revision agent has to number them.

For a self-hosted sandbox in Claude Managed Agents, where a worker on your own machines executes the agent's tools, webhook-driven wake runs in this order (Python SDK names):

1. Verify the `session.status_run_started` delivery with `client.beta.webhooks.unwrap()`.
2. Acknowledge the delivery by returning from the HTTP handler without waiting for the work.
3. In a background task, drain the queue with `client.beta.environments.work.poller(...)`, which yields claimed work items and stops at an empty queue when `drain=True`.
4. Pass each claimed item to `handle_item()`.

The reply does not wait for steps 3 and 4 because a session run outlives the webhook delivery timeout. The process has to stay alive until the drain finishes.